**`/v1/vaults/{vault_id}/credentials`: create and list**

`/v1/vaults/{vault_id}/credentials` is the path for the credentials of one vault in the Claude API's beta Vaults API. POST on this path is the Create a Credential operation, which creates a credential in the vault identified by `{vault_id}`. GET on it is the List Credentials operation, which lists that vault's credentials.

```
POST /v1/vaults/{vault_id}/credentials
GET /v1/vaults/{vault_id}/credentials
```